**One prefix for code that switches between Claude models**

An application that builds Amazon Bedrock inference profile IDs from a fixed prefix plus a changing base model ID needs a prefix with wide support. Prepending `global.` produces a listed ID for nearly every Claude model on `bedrock-runtime`, but not for Claude Opus 4.1 (`anthropic.claude-opus-4-1-20250805-v1:0`), which is deprecated and has no `global` profile in Anthropic's table. The prefix with no gaps in that table, Opus 4.1 included, is `us`.